A finance team's Zoom bot posts expense cards that have an approval button and a short form for comments. The developer, Amara, needs her server to tell a button press apart from a filled-in form.

The Zoom Chatbot API reports them as two separate webhook events, according to the Team Chat skill in the partner-built Zoom plugin (Anthropic's knowledge-work-plugins repository). `interactive_message_actions` is sent when a button is clicked and is used to handle button actions. `chat_message.submit` is sent when a form is submitted and is used to process form data.

Amara gives each event its own case in the webhook handler. The skill's button example checks the clicked button's value:

```javascript
case 'interactive_message_actions': {
  const { actionItem, toJid, accountId } = payload;

  if (actionItem.value === 'approve') {
    await sendChatbotMessage(toJid, accountId, {
      body: [{ type: 'message', text: '✅ Approved!' }]
    });
  }
}
```

The comments are processed in a second case for `chat_message.submit`.